Mechanism verification tests both states of whatever an eval's score is supposed to depend on, whether a tool, a memory store or an instruction file in a Claude API application. Run the eval with the mechanism disabled and confirm that the score drops. Run it with the mechanism enabled and confirm in the transcripts that it engages. A score that barely moves either way shows that the eval is not measuring the lever you plan to pull.